**Questions and answers: does my self-hosted Claude Managed Agents server stream replies?**

*Why does it matter whether replies stream?*
It decides the repair when short replies succeed and long ones fail. On a self-hosted Claude Managed Agents server that sends its model calls through a model gateway, that symptom has two different fixes. Streamed replies call for a change to the gateway's buffering, and unstreamed replies call for a change to read timeouts.

*How can I tell which case applies?*
Replies stream in every configuration but one: the server uses the `gateway` provider, and that provider's `streaming` setting, `inference.gateway.streaming`, is off. If your server is on any other provider, its replies stream.

*I never changed that setting. Can streaming still be off?*
Yes. For two formats of the `gateway` provider, `bedrock-invoke` and `vertex-raw-predict`, the setting is off by default. Check the format as well as any value that you set yourself.

*My server uses `vertex-raw-predict` with the default, and long replies fail. What do I change?*
Those replies aren't streamed, so work on the timeouts. Raise the read timeout of the model gateway until it matches `limits.model_call_timeout`, which is 20 minutes by default. Raise the read timeouts of the gateway's proxies to the same value, because the fix covers them as well as the gateway.

*Which number do I match if my server has a different limit?*
Match the value of `limits.model_call_timeout` on your server. The 20-minute figure is only the default.

*What if my replies do stream?*
Turn off buffering in the model gateway. If you can't do that, turn off streaming.